`total_cost_usd` and `modelUsage.costUSD`, the cost figures reported by the Claude Agent SDK for TypeScript, began including the 1.1× US-only-inference multiplier in version 0.3.239. This is the data residency multiplier. It is included when the response reports `inference_geo: "us"`. In that case the reported costs already contain the 1.1× factor, so applying it again would overstate them.